An events producer, Chloe, wants a screen backstage showing who is in a Zoom meeting right now. Her contractor proposes reusing the attendance-report call that already powers their post-event summaries.

That will not work, according to the Zoom plugin's guide "Retrieve Meeting Details and Subscribe to Events". Under the heading "Not Real-Time Events", it warns that Zoom's Reports API only provides historical data after a meeting ends, is not suitable for real-time monitoring, and has no WebSocket or webhook integration. The guide says to use it for auditing, analytics and compliance.

Chloe's summaries can stay on the Reports API, since they count as analytics on finished meetings. The live screen needs one of the guide's event patterns instead; its comparison table lists WebSockets, a low-latency, account-level option, as best for real-time dashboards.